**Seeing what Claude searched for and fetched**

A research lead wants to know which web pages fed a market summary built in Excel. So far he has asked analysts to list links by hand.

In every Claude for M365 add-in, the tool inputs sent to a custom OpenTelemetry collector (Claude Enterprise or direct-provider deployments) include the words of a web search and the full address of a fetched page, provided that call has a tool span; some calls have none. The recorded address keeps any query string, with the values of seven signing-related parameters such as `sig` replaced by `REDACTED`. It leaves out a user name, a password, and the part after `#`, so a link to one heading on a page is recorded without that anchor. Text that is not an `http` or `https` address is not recorded.

Collectors delivered by an administrator-managed settings document need the tool inputs category selected.